**What goes wrong when `configs` and my browser driver class disagree about which actions exist?**

The two directions behave differently in the browser toolset of Anthropic's Python and TypeScript SDKs, which is in beta. Members are the actions Claude can call, and `configs` sets each one's `enabled` flag.

If a member is disabled and Claude calls it, the SDK refuses the call before any of your driver code runs. If you enable a member that the class doesn't implement, you get a configuration error. This line fails that way when `MyBrowser`, your driver, has no `read_console`:

```python
browser = MyBrowser(backend, configs={"read_console": {"enabled": True}})
```

The exception is a class that overrides `execute`. The SDK counts every member of such a class as implemented, so enabling one isn't an error.